Marisol directs a small literacy nonprofit, and her volunteer program runs on memory. New helpers get whatever explanation the nearest staff member has time to give, and nobody can say for certain who has finished training. She wants the program to look and run like a professional operation before it grows further.

Claude Academy has a use case for this, titled "Create a volunteer management system." It belongs to the Operations category, is done in Claude, and is rated at about 15 minutes. Following it, a nonprofit has Claude produce four kinds of material: role descriptions, onboarding processes, communication templates and tracking tools. Together these professionalize how volunteers are managed and help the program scale. Marisol would open a conversation with Claude, describe her organization and the documents she needs, supply background about her program, and then refine the results with follow-up prompts.